**Choosing a deletion mode in a Go worker**

A Go worker for Claude Managed Agents (beta) self-hosted sandboxes propagates memory file deletions to the store when its options say nothing on the matter. The reason is that the field's zero value is `environments.MemorySyncDeletionsEnabled`. Constants also exist for never deleting and for merely logging, the latter being `environments.MemorySyncDeletionsLogOnly`. Whichever you pick goes in the `MemorySyncDeletions` field of `environments.EnvironmentWorkerOptions`.

```go
// Same result as omitting the field
environments.EnvironmentWorkerOptions{
	MemorySyncDeletions: environments.MemorySyncDeletionsEnabled,
}
```